Late on a Friday, the technical lead of a three-person tutoring startup wants a quick look at the details of one of their Claude environments. She has a terminal, an API key and the environment's ID, and no wish to write a program for a single lookup.

A curl call to the Claude API's Get Workspace endpoint (beta) does it. With the Workspace ID in `WORKSPACE_ID` and the key in `ANTHROPIC_API_KEY`, she runs:

```bash
curl https://api.anthropic.com/v1/organizations/workspaces/$WORKSPACE_ID \
    -H 'anthropic-version: 2026-10-21' \
    -H "Authorization: Bearer $ANTHROPIC_API_KEY"
```

The API key travels as a Bearer token in the `Authorization` header. The host `api.anthropic.com` is the one for calling the Claude API directly; Claude Platform on AWS and Google Cloud (Anthropic managed) each use a different URL and different credentials for the same lookup.